**Worked Example: Preparing Counterparty Redlines with the vendor-agreement-review Skill**

Suppose an in-house lawyer reviews a vendor's services agreement using the commercial-legal plugin from Anthropic's claude-for-legal repository, with a CLM (contract lifecycle management) system connected through MCP. The steps show what the plugin's vendor-agreement-review skill instructs Claude to do.

**Check history.** After the review, Claude looks for existing agreements with this vendor, because they may inform negotiating posture. The skill's own illustration is "we already gave them 24-month cap on the last deal." Claude also pulls the matching workflow template and offers to create the CLM record, with the memo attached and approvers pre-routed.

**Size each edit.** Every change uses the smallest edit that achieves the team's playbook position.

- A number is off, so a word changes before any phrase does: "twelve (12)" becomes "twenty-four (24)".
- A payment term is too narrow, so the phrase changes and the sentence survives: "paid by the Buyer" becomes "paid and payable by the Buyer".
- A compound condition is tangled, so "(a)" and "(b)" split it before anyone considers replacing the sentence.
- Where a sentence cannot be saved, it is replaced before the clause is.

**Handle the exception.** Assume §8.2 sits so far from the team's position that surgical marks would be harder to read than a fresh draft. Only then is the whole clause replaced, and the cover note discloses it: "We've replaced §8.2 rather than marking it up because the changes were extensive. Happy to walk you through the delta."

**Separate internal from external.** The review memo inherits any privileged or confidential status of the agreement, so it stays within the privilege circle and is marked and stored with privileged materials. The redlines going to the vendor are an external delivery, so the work-product header comes off first.